`onChatStatusChangedNotification`, `onChatMessageEditNotification` and `onShareMeetingChatStatusChanged` are callbacks of the Zoom Meeting SDK's `IMeetingChatCtrlEvent` interface. The first is called when chat privileges change, the second when a message is edited, and the third when meeting chat sharing starts or stops. The Windows example in the Zoom plugin for Claude declares them as follows:

```cpp
virtual void onChatStatusChangedNotification(
    ZOOMSDK::ChatStatus* status
) override;

virtual void onChatMessageEditNotification(
    ZOOMSDK::IChatMsgInfo* chatMsg
) override;

virtual void onShareMeetingChatStatusChanged(bool isStart) override;
```